A manufacturer has a Java server and a C# desktop tool that both send maintenance logs to the Claude API for summaries. The lead developer wants matching failure handling: flag a bad model ID, back off when requests come too fast, and log the remaining API errors.

Both SDKs support a three-step chain that moves from specific exception classes to the base class. In Java, with classes from `com.anthropic.errors.*`:

```java
catch (NotFoundException e) { /* 404 */ }
catch (RateLimitException e) { /* 429 */ }
catch (AnthropicServiceException e) { /* base class */ }
```

The C# equivalent:

```csharp
catch (AnthropicNotFoundException) { /* 404 */ }
catch (AnthropicRateLimitException) { /* 429 */ }
catch (AnthropicApiException) { /* base class */ }
```

The final class has a different name in each language: `AnthropicServiceException` in Java and `AnthropicApiException` in C#.